Graders checking a newsroom's Claude chart-captioning tool flip between the transcript and a shared folder to find which chart each caption describes. Claude Platform's hillclimb eval report can put the chart in front of them. Under the v2 state schema, an `Example` (one eval row in `state.json`) accepts an `attachments` array of type `Attachment[]`. It holds input artifacts, and the report renders them above the first user turn in the transcript view.

```json
{
  "id": "chart-03",
  "prompt": "Write a one-sentence caption.",
  "attachments": [{ "kind": "svg", "ref": "inputs/rainfall.svg", "alt": "Monthly rainfall" }],
  "results": { "baseline": [] }
}
```

Files that the model wrote, such as generated plots, belong elsewhere. A transcript `Turn` has its own `attachments`, which render below that turn's content.